**Anatomy of one command line: MCP tunnels `setup init`, token by token**

The command below attaches to an existing MCP tunnel on Claude Platform, where tunnels are in research preview. Values in angle brackets are placeholders.

```bash
docker compose run --rm setup init \
  --api-url <claude-api-base-url> \
  --tunnel-id <tnl_...> \
  --output dir:/data \
  --token-version 1
```

**`setup init`.** The setup component is the `setup` binary that ships inside the `mcp-proxy` image. `init` is one of its two documented subcommands; the other is `renew-cert`.

**`--api-url`.** This is the base URL of the Claude API. It is required and nothing fills it in by default. The flag can be dropped from the line when the `API_URL` environment variable supplies the value.

**`--tunnel-id`.** Tunnel IDs start with `tnl_`, and naming one tells `init` to attach to that tunnel. `TUNNEL_ID` is the environment equivalent. The flag has no default: without an ID, `init` creates a tunnel, except on a re-run whose output already holds an ID, which is then reused.

**`--output`.** Two forms are accepted. `dir:/path` names a directory and `k8s-secret:NAME` names a Kubernetes secret. A Compose run is not in a Kubernetes pod, so the destination has to be given. `renew-cert` takes the same flag with the same rule.

**`--token-version`.** The string exists for change detection and has no default. Both the Compose example and the Helm chart begin with `1`. Running `init` again with a different string, such as `2`, rotates the tunnel token.

Credentials do not appear on this line, because `init` reads its Workload Identity Federation settings from environment variables.